If an application runs Claude Opus 4.7 and needs to dial token use up or down, only one cloud platform lacks a listing for it, namely Microsoft Foundry (hosted on Azure). Everywhere else the model is covered. Amazon Bedrock covers it twice, once for Messages API requests and once for Managed Agents. The control is called effort: `output_config.effort` on a Messages API request, or `effort` on an agent's model object or a session's model override.